**Is it true that listing carrier peering numbers and listing ordinary peering numbers in Zoom Phone need the same permission?**

Yes. In the granular OAuth scopes reference that ships with the Zoom plugin for Claude (anthropics/knowledge-work-plugins), the Zoom Phone Provider Exchange group has two listing endpoints, "List carrier peering phone numbers" and "List peering phone numbers", and both map to one scope name. Each is listed with these two forms:

```
phone:read:list_peering_numbers:admin
phone:read:list_peering_numbers:master
```

No separate carrier-specific scope appears for the first endpoint, and neither endpoint has a version without a suffix. An app that calls both listing endpoints therefore deals with a single scope name, `phone:read:list_peering_numbers`, in its `:admin` or `:master` form.